**Watching someone else's screen share in the Zoom Video SDK for Web**

Two pairs of calls on the `Stream` media object let an app display another user's shared screen in the Zoom Video SDK for Web. One pair takes a user ID and an optional element and resolves to a `VideoPlayer` in both directions: `attachShareView` and `detachShareView`. The other pair is built around a canvas, which is passed with the user ID to `startShareView`, and viewing ends with the argument-free `stopShareView()`.

```typescript
const player = await stream.attachShareView(userId);
await stream.detachShareView(userId); // Promise<VideoPlayer>
```